A solo developer looks after a small clinic-booking app that sends texts, rents phone numbers and handles calls through Telnyx. When something goes wrong, she wants help inside Claude with reading the results she gets back, whichever part of the service is involved.

The Claude marketplace on claude.com lists a plugin for this, named Telnyx AI. It helps troubleshoot four areas: Telnyx messaging, numbers, voice events and AI Assistants. It does so with ten offline guides. Using it, she can compare sample configurations and interpret three kinds of results: delivery, routing and indexing.

To install it, she opens the Telnyx AI listing at https://claude.com/marketplace/plugins/telnyx-ai and chooses "Add to Claude". The included skills that the listing names are `assistant-diff`, `conversation-quality`, `embedding-status`, `telnyx-messaging`, `telnyx-numbers` and `telnyx-porting-in`.